A portfolio company earns "Go" only when it passes three gates, and a single failure puts it at "Wait" with a note explaining what would unblock it. It must produce a clean input (a customer list, invoice feed or contract repository) with no 6-month data project first. A management team member must drive the work, since a sponsor who will "support" it does not count. A pilot must be possible in 30 days using one team, one workflow and off-the-shelf tooling. These gates form the per-company scan in `ai-readiness`, a private-equity skill in Anthropic's anthropics/financial-services repository.